A `cache_control` breakpoint budget of four has to cover a whole Claude API computer use request. The first goes after the system prompt and tool definitions. As many as three more go on the most recent turns, each on that turn's last `tool_result` block, and they advance with every new turn. A batch action, where Claude issues several computer calls in one turn, deserves just one: multiple breakpoints inside it behave as a single breakpoint, though each uses up one of the four.